**Worked example: requesting a knob with 3D Print Designer**

Suppose a person owns a 3D printer and needs a knob. They have added 3D Print Designer, a plugin from the Claude marketplace, and they explain in plain language what the knob should be like, asking for it as a 3MF file.

The request matches the stated purpose of the plugin's component named 3d-print-designer. That component is meant for cases where someone needs a functional part for a 3D printer and describes it in words, or asks for an STL or 3MF file of one. A knob is among the examples it lists, alongside a bracket, box, holder, stand, hook, spacer and adapter.

According to the plugin's listing, the work then goes as follows:

1. Claude writes the design of the knob as OpenSCAD code.
2. Claude checks a picture of the part and checks the measurements.
3. The person gets the file for their printer, here 3MF, with STL as the other format on offer.
4. Claude also gives the person the OpenSCAD code.

The fourth step matters if the design needs revising. Should the person later want the knob a little different, they already hold the code, which 3D Print Designer provides so that the part can be changed afterward. The same sequence of code, check and handover would apply had the person described a stand or a holder.